# Worked example: screening for diabetes trials with Claude's ClinicalTrials.gov connector

A clinical research coordinator at a Boston site wants recruiting studies that suit the site's diabetes population. The ClinicalTrials.gov connector, which gives Claude access to the ClinicalTrials.gov trial registry, suits this work: coordinators, trial recruiters and research navigators use it to screen institutional patient populations for eligibility and to find recruiting studies for referral programs.

**Step 1: Connect.** As an individual Claude user, the coordinator goes to Settings > Connectors, finds "ClinicalTrials.gov" and clicks "Connect".

**Step 2: Describe the population.** She writes:

```
Find recruiting Phase 3 diabetes trials with HbA1c eligibility criteria between 7-10% for our Boston research site
```

The HbA1c requirement is a job for `search_by_eligibility`. That tool screens trials on demographic and clinical criteria (age, sex) and looks for keywords in the text of the inclusion and exclusion criteria, which are the rules for who may and may not enroll. Sample keywords are "HbA1c > 8%", "BRCA mutation" and "ECOG 0-1".

**Step 3: Read a candidate in full.** For a promising study, she asks for details by its NCT identifier, the ID of a specific trial in the registry. `get_trial_details` takes that identifier and returns the complete inclusion and exclusion criteria, the study design and methodology, primary and secondary endpoints with their measurement timeframes, every study location with contact information, sponsor details, enrollment targets and links to published results. The location contacts show her whom to approach about referrals.

**Step 4: Involve the investigator.** The site's principal investigator can use the same connector to find collaborators, see which sites are most active in diabetes and verify investigator track records.